**Q: Our Slack channel has tools connected to it. Can Claude use those, or is it limited to talking?**

Claude can use them. In Claude Tag, where Claude joins your team's Slack workspace as a member, the tools connected to a channel are available to Claude when it works in that channel. A request you tag Claude with can therefore rely both on what has been posted in the channel, which Claude has read before answering, and on the channel's connected tools. Keep in mind that what Claude can reach is one of the things that changes between a DM, a public channel and a private channel, so where you ask matters.